To learn whether a Claude for Office user is running an outdated manifest, compare the version last uploaded with the version tag in the add-in's error paste; a lower tag means the manifest is stale. That tag, such as `unified-1.0.0.11`, is the `m` key in the `Manifest params:` block. To learn whether the user overrode settings in the form, diff that block against `Request:`, which shares its snake_case keys: identical values show the manifest passed through unchanged, and differing ones show typed overrides. Both checks come from the `debug` command of Anthropic's claude-for-msft-365-install plugin.